**Q: Max plan, work account connected. Does Claude send Teams messages without checking with me first?**

By default it checks, outside "Automatically approve" mode. On Free, Pro, Max, and Ultra plans, Claude asks before it uses the Microsoft 365 connector's Teams tools to send a chat message or to post or reply in a channel. If you'd rather skip the confirmation, you can choose Always allow for these tools, just as you would for any other tool, and Claude will then use them without asking each time. "Automatically approve" mode is handled differently, and Teams messages can go out there without a prompt. Sending Teams messages at all requires that your admin has enabled write tools.